Keeping a separate credential for each customer is possible when a product bills Claude API usage to customers through Linked billing, which is in beta. A request sent with Acme's credential can charge Acme's Claude organization and nobody else's. This works because the credential counts as the operator service account, the non-human account in the developer's organization that alone may bill linked customers. The credential in question is the customer's own OAuth access token.